**Briefing: a Code with Claude session about a marketer who used Claude Code**

Code with Claude lists a session on claude.com titled "13 years to 24 hours: How I used Claude to solve a problem I had no business solving." Its subject is a man who joined a wholesale cigar company as a marketing hire, not as an engineer.

**The story.** According to the session's description, this marketing hire used Claude Code to out-ship his dev agency. "Dev agency" is short for development agency, and to out-ship someone is to deliver more finished work than they do. The description goes on to say that he became "the most effective engineer his company never hired," a phrase that plays on the fact that the company had taken him on for marketing.

**The takeaway offered.** Besides the personal account, the session presents a framework in four parts. The description says that anyone can borrow it.

**Whose claims these are.** The comparison with the dev agency, the label of most effective engineer and the statement that the framework is open to anyone all come from the session's own description. That description does not name the four parts, the cigar company or the Claude model involved.